Priya is writing her first Claude Code hook, a script that runs automatically at a lifecycle event. It checks whether tests pass, and she has written two branches: one prints a blocking answer, and the other prints `"decision": "allow"` for the good case.

That second branch uses a value that doesn't exist. The top-level `decision` field in hook JSON has a single value, `"block"`:

```json
{
  "decision": "block",
  "reason": "Test suite must pass before proceeding"
}
```

To let the action go ahead, the hook says nothing about a decision. Priya can print JSON that leaves `decision` out, or exit 0 with no JSON at all. Words like allow and deny belong to other fields, such as `permissionDecision` for `PreToolUse` and `decision.behavior` for `PermissionRequest`, both nested in `hookSpecificOutput`.